Jun, a sales associate whose company uses the Claude Enterprise plan, finds the calendar service he wants in the Claude Connectors directory. His personal Claude account at home showed a button to connect. At work the same page offers no such button, and he suspects a browser problem.

Nothing is broken. On a Claude Team or Enterprise plan, what a member sees depends on whether the connector, the link between Claude and the outside service, has been added for the organization. If it hasn't, the member sees **Request** or a note to ask an organization Owner instead of a connect button. Jun selects **Request** if it is shown, or follows the note and asks an Owner. After an Owner adds the connector for the organization, Jun connects with his own account.